While inspecting a generated science lesson file, an edtech engineer finds the closing prompt for students but cannot see where the rules for judging answers are meant to go. In the `k12-lesson-plan-creation` skill of Anthropic's anthropics/k12-teacher-skills repository, the science mapping for `lesson.json` defines the exit ticket, the lesson's final one-item check, this way:

```
shared.exit_ticket: {student: <prompt>, teacher?: <collection note>}
```

The `student` field is the prompt, and the optional `teacher` field is a note about collecting responses. The sort criteria are not part of this object. They go in a separate `cards` block, placed in the lesson plan after the exit ticket is pulled in. The file `example_lesson.json` shows this arrangement, so the engineer can look there for a worked case.